Losing an `effort` setting is an avoidable mistake while rewriting structured-output calls for `anthropic` Python SDK 1.x. A raw schema dict that used to sit in `output_format` moves to the same argument that may already hold `effort`. Check each Claude call for an existing `output_config` first, and where one is present, add a `"format"` entry to it so that both settings remain.

```python
config = {"effort": effort}  # already passed by this call
config["format"] = {"type": "json_schema", "schema": schema}  # formerly output_format

client.beta.messages.create(..., output_config=config)
```